`invalid upstream (must be scheme://host:port)` is what a developer of a bike-sharing operations tool sees when his settings load. His script generates the forwarding entries from a service inventory, and some entries end in `/mcp`.

That message comes from the MCP tunnel proxy, part of MCP tunnels on Claude Platform (research preview). Its `routes` field maps a subdomain or full hostname to an upstream URL, the address of the MCP server behind the proxy. Every upstream value must be exactly `scheme://host:port`. A path is rejected at config load with that error, and the port is mandatory.

The generator also has to emit a flat string map (`map[string]string`) rather than a list:

```yaml
tunnel_domain: tunnel.example.com
routes:
  docks: http://10.2.0.11:9000
  repairs: http://10.2.0.12:9000
```

Dropping `/mcp` loses nothing, since the proxy forwards the request path and query string to the upstream unchanged.